**Which design variants get measured**

A variant whose model did not regenerate cleanly after its parameters changed is logged as failed and left unmeasured in the Claude for Manufacturing plugin. One unhealthy item in the Fusion timeline is enough to fail it. The plugin's CAD adapter reference, `cad-adapter.md`, makes this decision from each timeline item's `healthState`, which is read with a `readOnly: true` script because the Fusion connector offers no read command for regeneration health.